After weeks on a stubborn feature, a backend engineer has Theme Examples, a plugin from the Claude marketplace, running in the Claude desktop app. A teammate mentioned that the screen can put on a small celebration, and he wonders what starts it and whether he can show it off at a team demo.

The celebration is fireworks, which go off over the theme, meaning the animated backdrop that the plugin places behind the chat. There are two triggers. The automatic one is a word: the fireworks go off when Claude says "merged". The manual one is a command that sets them off by hand:

```
/fireworks
```

For the demo he doesn't need to wait for Claude to say "merged". Typing `/fireworks` is enough.